**The Claude Design editor**

Claude Design's editor, introduced as new in Anthropic's article "Claude Design now stays on brand for daily work," gives users direct, fine-grained control over every element of a design. Its layout controls let a user drag, resize, and align elements. Anthropic also addressed reliability, saying that hundreds of stability fixes make the editor hold up under real use.